**freee plugin: what its listing says users can do**

The freee plugin for Claude, according to its marketplace listing, lets users draft journal entries, automate data registration and get instant analysis of their business data. These tasks are started by describing what is needed in natural conversation with Claude. The English description closes on the claim that the plugin turns everyday back-office tasks into conversations. All of these statements come from the plugin's own description in the Claude marketplace.